**Why a working bucket still has to be linked to each workspace**

A team that wants three Claude Platform workspaces to store Sealed Safety Data in its own Google Cloud Storage bucket makes three separate links, one per workspace. Before any link is made, Anthropic has to verify the bucket. Claude Console users get that verification by passing the setup test, and Admin API users get it by activating the bucket. Linking is called selecting the bucket in the Console and attaching it in the API. This verify-then-link order is how customer-owned storage works in Enterprise Frontier Safeguards, a beta offering.